`"enforced_spend_limit_reached"` is the value to compare against when checking whether an error event (an error sent inside a started Claude API stream) reports the monthly spend cap. Ruby writes it as the symbol `:enforced_spend_limit_reached`, Go as `anthropic.ErrorCodeEnforcedSpendLimitReached` and Rust as `ErrorCode::EnforcedSpendLimitReached`. An error event may or may not have a code, and a branch for the code's class doesn't catch it. With the latest Python SDK, the branch looks like this:

```python
except anthropic.APIStatusError as e:
    if e.error_code == "enforced_spend_limit_reached":
        print("\nMonthly spend cap reached:", e.api_message)
    else:
        raise
```